CoinMarketCap MCP, available as the CoinMarketCap plugin in the Claude marketplace, offers both on-chain metrics and derivatives data. The on-chain metrics that its listing names include address distribution, whale tracking and transaction fees. For derivatives, the listing gives open interest, funding rates and liquidation volumes as examples of the data that a user can monitor.